A game developer, Aiko, is halfway through a months-long engine migration with Claude Code and wants the same Opus version from start to finish. One day a new terminal session opened on a later release than the one she had picked, and she began checking `/status` by hand every morning.

A newer model can replace a pick made in Claude Code. To stay on one version in the terminal, Aiko saves the full model ID:

```text
/model claude-opus-5-5
```

In an interactive session, typing `/model <name>` directly switches the model and saves it as her default for new sessions, by writing the `model` field in her user settings. Because the saved value names one version, it keeps her on Opus 5.5. Project or managed settings, `ANTHROPIC_MODEL` in her shell, or an organization default can still take priority over it.